**Context engineering as a resource problem**

Context engineering, as Anthropic's engineering blog post on effective context engineering for AI agents frames it, is a resource problem. The blog treats context as finite and subject to diminishing marginal returns. Its core discipline is finding the smallest set of high-signal tokens that maximize the likelihood of the desired outcome. For a developer building agents with Claude, compaction, tool-result clearing and memory are among the strategies that serve this goal by making the context window more efficient.